# Two data-handling statuses, one endpoint: ZDR and HIPAA for thinking titles

Claude Platform reports data handling for a feature under more than one heading, and the headings can disagree. Thinking titles, a beta feature that streams short status lines while Claude thinks, show this clearly.

| Heading | Status for thinking titles |
| --- | --- |
| Zero data retention (ZDR) | Eligible, with restrictions for Covered Models |
| HIPAA | Not eligible |

Both rows describe the same traffic: calls to the Messages API endpoint `/v1/messages` that use `display: "titles"` in the `thinking` field.

## Zero data retention

Titles are ZDR eligible. The eligibility is qualified, because restrictions apply to Covered Models, so a developer should check those restrictions for the model in use before relying on the status.

## HIPAA

The favorable ZDR status does not carry over. Titles are not eligible for HIPAA readiness, and the API enforces this. When an organization is HIPAA-enabled, any request that includes the beta header `thinking-display-titles-2026-12-01` comes back with a 400 error.

The trigger is the header. That detail matters because titles cannot be requested without it: setting `display` to `"titles"` and leaving the header out also returns a 400 error. A HIPAA-enabled organization therefore has no combination that yields titles. Its requests need two changes together:

1. Leave out `thinking-display-titles-2026-12-01`.
2. Use a display value other than `"titles"`.

Changing only the display value leaves the header in place, and the request still fails. Shared code that attaches this beta header to every Messages API call would fail on all of those calls for a HIPAA-enabled organization, including the ones that never ask for titles.